**Q: As an admin, I want developers to keep reading external sites in Claude Desktop's Browser pane, but I don't want Claude touching those pages. Is blocking browsing my only option?**

No, the `browserExternalPageTools` managed setting does exactly this. Set it to `"disabled"` and, in the Code tab, users can still visit external sites while Claude's tools can't read or act on them. The other setting, `disableBrowserExternalNavigation`, is for blocking external sites for users and Claude alike.

Before deploying either one, note that both also restrict the built-in browser in the Desktop app's Cowork and chat, and more tightly there. With `browserExternalPageTools` disabled, Claude's tools in Cowork and chat lose localhost pages too.